**The release number of a tunnel stack covers the chart only**

The release number of a Claude Enterprise MCP tunnel stack is the version of its Helm chart, and the images inside the release can have other versions. Release 3.0.0, from December 15, 2026, showed this:

| Component | Version |
| --- | --- |
| Helm chart `tunnel` | `3.0.0` |
| Tunnel client image `tunnel-client` | `v0.4.9` |
| Proxy image `tunnel-gateway` | `v1.0.0` |

Only the chart's version matched the name of the release.